Only one event type should set a self-hosted Claude Managed Agents worker in motion, so a Python webhook handler has to sort verified deliveries. When the event is anything other than a run starting, the handler answers `{"status": "ignored"}` and does nothing more. When a run has started, it schedules the queue-emptying coroutine with `asyncio.create_task(drain())` and answers `{"status": "accepted"}`. Hold on to the created task where the framework may otherwise garbage-collect it. The test behind this split compares `event.data.type` with `"session.status_run_started"`.